Everyone on Marcus's warehouse systems team says they are drowning, but when he raises it with his director, the reply is "show me the numbers." He also has to argue either for a new hire or for dropping a project.

Both of his problems are among the situations that the capacity-plan skill in Anthropic's Operations plugin is meant for. The skill's description lists four: heading into quarterly planning, a team that feels overallocated when the numbers are needed, a decision between hiring and deprioritizing, and stress-testing whether upcoming projects fit the people available. Overallocated here means having more work assigned than hours to do it. Marcus runs `/capacity-plan` with his team as the scope, and the workload analysis and utilization forecasting give him figures for the conversation with his director.